The MCP Tool Annotations Interest Group produces recommendations, not binding decisions. Its charter places binding specification changes out of scope. When the Model Context Protocol (MCP) specification changes, the change is made through the SEP process, in which proposals called SEPs are put forward. The Interest Group can review an annotation SEP and recommend a direction to its authors, but its recommendation does not alter the specification.